To prove that setup worked, a ski-resort snow-report writer sends one tiny Claude request the instant a resort finishes approving payment. The check sometimes fails, and the app tells the resort to start over, although the same request succeeds by hand a minute later.

The resort doesn't need to start over. With Linked billing, a beta Claude API feature that charges requests to a customer's Claude organization, the connection made by the approval can take about 10 seconds to work after the code exchange, the step where the back end trades the approval code for tokens. A first billed request in that window can be refused with `user_profile_billing_not_authorized`, found in `error.details.error_code` on `/v1/messages`.

Note when the exchange finished, wait until the 10 seconds have passed, and send the request again. If the same refusal comes back afterward, timing isn't the cause and it needs troubleshooting.